An indie game artist's script is meant to get Claude's feedback on a sprite sheet saved as `image.png`. The first draft puts the file's raw bytes straight into the request, and a second draft encodes them but never turns the result into text.

In the Claude API, the `data` field of a base64 image source holds a base64 string. After `import base64`, the Python pattern produces it in three steps: open the file in `"rb"` (binary read) mode, encode the bytes with `base64.standard_b64encode(f.read())`, and convert that output to text with `.decode("utf-8")`.

```python
import base64

with open("image.png", "rb") as f:
    image_data = base64.standard_b64encode(f.read()).decode("utf-8")

source = {"type": "base64", "media_type": "image/png", "data": image_data}
```

That dictionary becomes the `source` of an `{"type": "image", ...}` block in the user message's `content` list, sent with `client.messages.create` to a model such as `claude-opus-5-6`.